**Q: I keep seeing a "sprint-planning" skill mentioned for Claude. Where does it live, and what is it for?**

The sprint-planning skill belongs to the product-management plugin in Anthropic's GitHub repository anthropics/knowledge-work-plugins, in the file `product-management/skills/sprint-planning/SKILL.md`. Its job is to plan a sprint: it scopes the work, estimates the team's capacity, sets goals and drafts a sprint plan. The plugin is designed primarily for Cowork, Anthropic's agentic desktop application, though it also works in Claude Code. Its README gives these installation commands:

```
claude plugin marketplace add anthropics/knowledge-work-plugins
claude plugin install product-management@knowledge-work-plugins
```